A firmware developer, Henrik, opened a pull request just before his only reviewer went on a two-week holiday. He left his desktop and terminal running so that Claude would keep tending the change. About a week later, the follow-up had ended although he had touched nothing.

Nothing broke. Claude Code calls this ongoing work a watch, and it starts after `/ship`'s review or when `/steward` is typed. A watch stops once about seven days have passed. The line that starts `Stopped watching` then gives the reason `the watch reached its time limit`.

For a pull request that waits longer than that, Henrik has to start the watch again himself. He types the command that the `Stopped watching` line gives, if it gives one. In a terminal session, typing `/tasks` while Claude is idle shows whether a watch is running.